After buying three small competitors, a fitness-coaching company collects the model IDs in their code and wants to know which ones are dead. All of the apps call the Claude API.

These Sonnet models are retired and no longer available:

| Model | ID | Retired |
|---|---|---|
| Claude Sonnet 4.5 | `claude-sonnet-4-5-20250929` | Nov 30, 2026 |
| Claude Sonnet 4 | `claude-sonnet-4-20250514` | Jun 15, 2026 |
| Claude Sonnet 3.7 | `claude-3-7-sonnet-20250219` | Feb 19, 2026 |
| Claude Sonnet 3.5 | `claude-3-5-sonnet-20241022`, `claude-3-5-sonnet-20240620` | Oct 28, 2025 |
| Claude Sonnet 3 | `claude-3-sonnet-20240229` | Jul 21, 2025 |

The dates hold for the Claude API, Claude Platform on AWS, Microsoft Foundry and Claude Models on Google Cloud (Anthropic managed). Amazon Bedrock and Google-managed Google Cloud set their own schedules, and Bedrock's `bedrock-runtime` still serves Claude Sonnet 4.5. The current Sonnet to move to is Claude Sonnet 5.6, `claude-sonnet-5-6`.